**Long tool conversation in Go: how to swap history for a summary?**

With the Claude API's Go SDK, use compaction on the beta tool runner (`BetaToolRunner`, which manages the tool use loop automatically). Compaction here means replacing the conversation history with a summary. Call this method on your runner:

```go
runner.CompactBeforeNextTurn(anthropic.BetaCompactionConfigUnionParam{})
```

The argument shown is an empty `anthropic.BetaCompactionConfigUnionParam` value. The feature needs its own beta flag: include `anthropic.AnthropicBetaCompact2026_09_04` in `Betas`. Take care to use that constant specifically, since the runner's `AddTools` and `RemoveTools` methods rely on a different one, `anthropic.AnthropicBetaInlineTools2026_09_15`.